Which model you call affects how to ask for less reasoning on Claude Platform. Claude Sonnet 5.6 can make mistakes in multistep calculations when asked for a direct answer, so its conversations should open with the system prompt text given in its own prompting guide. The general wording is a system prompt that says: "Thinking adds latency and should only be used when it will meaningfully improve answer quality, typically for problems that require multistep reasoning. When in doubt, respond directly." Placed there, the line asks for less adaptive thinking on every turn.